**I always register a tag value before assigning it to a project. For one key the Claude Admin API answers `tag_key_not_list`. Isn't adding the value required?**

Not for that key. In the project tags beta (beta header `ce-project-tags-2026-10-09`), the `400` error code `tag_key_not_list` means that the tag key takes any value. For such a key you can neither list its values nor add to them.

Skip the add step and set the value directly on the project. Adding a value matters for the other kind of tag key, the kind that takes only values on its list. If your script handles both kinds, treat `tag_key_not_list` as the signal to go straight to setting the tag.